Claude is available through four products with similar names:

- **Claude Platform on AWS:** the Claude API platform, billed through AWS Marketplace and managed in the Claude Console and the AWS Console.
- **Claude in Amazon Bedrock:** an AWS-native service, managed in the Amazon Bedrock console and billed as AWS service usage.
- **Claude Enterprise procured through AWS Marketplace:** a plan for claude.ai, the chat product, managed at claude.ai. It is not an API platform.
- **Direct Anthropic accounts:** the first-party Claude API and claude.ai plans, billed by Anthropic and managed in the Claude Console and at claude.ai.